**What is this Yardi Deal Manager thing in the Claude marketplace?**

Yardi Deal Manager is a plugin listed in the Claude marketplace. Its stated purpose is to "Surface commercial leasing pipeline insights from Yardi Deal Manager." It works by connecting your Yardi Deal Manager data to Claude, so that you can interact with that data conversationally. In practice, you put a question about your leasing pipeline to Claude in ordinary language, and the plugin gives Claude a way to draw on your Yardi Deal Manager data for the answer. The marketplace listing has an "Add to Claude" button for adding the plugin.